**Completeness over call count when building a tear sheet**

Complete data matters more than a low number of tool calls under the query strategy of S&P Global's tear-sheet skill in the GitHub repository anthropics/financial-services. For that reason, the 4-6 retrieval steps laid out for each audience are treated as a place to begin and not as a hard limit. Those steps form the query plan, and one appears in every audience reference file (Equity Research, IB / M&A, Corp Dev and Sales / BD).